**Q: Which flag do Claude Code action steps need in claude-agent-sdk-typescript workflows?**

They need `--permission-mode auto`, passed in `claude_args`. In the anthropics/claude-agent-sdk-typescript repository, the rule applies to every workflow step that runs the Claude Code action, and the repository's CLAUDE.md counts two kinds of step. One kind has `uses: anthropics/claude-code-action`. The other is a local action with a `claude_args` input. The value to include in `claude_args` is:

```text
--permission-mode auto
```

CLAUDE.md calls this auto permission mode and lists it as the third protection for jobs that call Claude, after the egress-firewall runner and the network allow list. A job that cannot meet it is recorded, with the reason, in the `EXEMPT_FROM_AUTO_MODE` table.